The sec-default README in the anthropics/claude-code repository lists known limits of the best-effort check that keeps a person's mod from running the model's call before it is allowed. They include a command that is encoded, split, written to a file first or handed over in the environment; wrappers off the check's list; other quoting or an added argument; other MCP tools that run code; a settings file's path built in pieces; links and other aliases of a path; a plugin's command hooks and MCP servers; and `$.http.fetch`.